Whether a personal GitHub access token was imported, rejected, or failed to import for use with Claude Code can be read from the `result` field of a Compliance API activity. Successful and unsuccessful attempts by a user fall under one type, `github_token_import`, which this request selects from the activity feed:

```
GET /v1/compliance/activities?activity_types[]=github_token_import
```